# Decision Guide: Sync Members, Groups or Both in Claude Enterprise?

On the Claude Enterprise plan with SCIM provisioning, a manual sync refreshes your organization from WorkOS, the integration that connects it to your identity provider. Before it runs, you pick what it covers.

| What needs refreshing | Choose | What the sync updates |
|---|---|---|
| Seats, seat tiers or seat roles | Members | The record of which members map to seats, seat tiers and the roles Custom, User, Admin and Owner |
| Capabilities for custom roles, or group spend limits | Groups | The record of which SCIM groups exist and who belongs to them |
| Items from both rows | Both | Both records |

**Choosing members.** Take care with this option, because a member sync can affect members' login access to Claude.

**Choosing groups.** This option fits the case where a person with a custom role has the wrong capabilities after a change of group. Group membership is what decides the capabilities available to members with custom roles, and it also governs group spend limits.

**Which button?** The choice of members, groups or both is offered in two places, so use whichever page is closer. At Organization settings > Groups, the button is "Check for updates" under SCIM sync. At Organization settings > Organization and access, the button is "Sync" in the User provisioning section.

**How much time?** A manual sync rescans WorkOS for the full list of members and groups in order to set an up-to-date baseline. Plan on roughly a minute for every 100 members in the organization. At that rate, a full resync of 1,000 members lasts about 10 minutes.